# Worked example: a Go service, its worker and `ant` scripts behind one gateway

A team runs a service on the Anthropic Go SDK, an environment worker, and shell scripts that call the `ant` CLI. Everything passes through a gateway that reads `X-Api-Key`. They upgrade to the releases for Claude API version `2026-10-21`, which send keys as `Authorization: Bearer <key>`.

**Step 1: look at the traffic.** The scripts reach the gateway through `ANTHROPIC_BASE_URL` (the `--base-url` flag does the same job). Running `ant` 2.0.0 with `--debug`, the team sees `Authorization: Bearer <REDACTED>` in the request log, where `X-Api-Key: <REDACTED>` used to be. One script exports `ANTHROPIC_API_KEY` and another pipes its key to `--api-key-stdin`, and both keys are now bearer tokens.

**Step 2: patch the service.** As an interim fix, the Go client writes the old header itself:

```go
client := anthropic.NewClient(
	option.WithHeader("X-Api-Key", apiKey),
	option.WithHeaderDel("Authorization"),
)
```

The second option matters because the host has `ANTHROPIC_API_KEY` set. Deleting `Authorization` keeps that key from being sent in addition.

**Step 3: check the worker.** The patch doesn't carry over. `environments.WorkPoller` and `environments.EnvironmentWorker` each are given their own key, so their requests omit a hand-set `X-Api-Key`. The TypeScript SDK's poller and worker behave similarly, leaving out default headers named `X-Api-Key` or `Authorization`.

**Step 4: change the gateway.** With scripts sending bearer tokens and a worker that ignores the hand-set header, the team updates the gateway to read the key from `Authorization`, then removes both options from step 2.